**What tool search solves in the Claude Agent SDK**

Tool search, the Claude Agent SDK feature that loads tool definitions on demand, addresses two problems that appear as a tool library grows. The first is context efficiency: definitions take up room, and 50 tools can use 10-20K tokens of the context window, which leaves less space for the actual work. The second is tool selection accuracy, which degrades when more than 30-50 tools are loaded at once.